Claude Academy doesn't import a learner's place in a course left unfinished on anthropic.skilljar.com, so there are two ways forward. The learner can start the course again in Academy, or finish it on the old site at least two days before that site closes in early December. A course finished there in time shows as completed in Academy, even if the learner has already run the import.